A developer may enable thinking on the Claude API, return a tool result, and find that the response holds only text with no new thinking block. That outcome is expected: further thinking waits for the next `user` message. For Claude to reason again right after tool results come in, the request needs interleaved thinking, which is automatic with adaptive thinking and model-dependent with manual extended thinking.